Where the `sec-default` plugin is seated in Claude Code, a mod that a person installed is kept from running the model's call ahead of the permission check allowing it. The safeguard is titled "The model's call waits for its check". An administrator should know that it is removed entirely by the same managed option that lets personal plugins overrule deny rules on `tool.check`, which is `allowModsToOverrideDenyRules`.